A receipt or supplier bill given to Claude reaches a company's books only after a person has approved it, when the company uses the Taokeh connector. Claude's part is to file a pending draft, meaning an entry that waits unposted. The next step belongs to someone at the company, who compares the draft with the original and gives approval inside Taokeh, the Malaysian small-business accounting software. Posting happens through that approval and no other way.